**`cosign verify-blob` in MCP Registry workflows**

`cosign verify-blob` checks the downloaded `mcp-publisher` archive against its Sigstore bundle in the example GitHub Actions workflows for the MCP Registry (in preview). It runs before the archive is extracted. cosign itself is installed with `sigstore/cosign-installer` pinned to a commit SHA (v4.1.2). Here `$archive` is the downloaded file and `MCP_PUBLISHER_VERSION` the pinned release tag.

```bash
cosign verify-blob \
  --bundle "$archive.sigstore.json" \
  --certificate-identity "https://github.com/modelcontextprotocol/registry/.github/workflows/release.yml@refs/tags/${MCP_PUBLISHER_VERSION}" \
  --certificate-oidc-issuer "https://token.actions.githubusercontent.com" \
  "$archive"
tar xzf "$archive" mcp-publisher
```